"Building effective human-agent teams (beta)" and "AI Fluency for Scientists (beta)" are the two beta courses in the "Become AI fluent" group of Claude Academy. "Building effective human-agent teams (beta)" has 5 lessons and 1 quiz, takes 45 min, and offers a completion badge. "AI Fluency for Scientists (beta)" has 40 lessons, takes 3 hr, and is listed without a quiz or completion badge.